**Q: There's no built-in terminal in my WSL session in Claude Code Desktop, and connectors are missing too. I'm signed in with my Claude account. Which setting turns them on?**

No setting does. A WSL session in Claude Code Desktop on Windows, which runs inside a WSL 2 distribution, may lack the integrated terminal, connectors, or both, and you can't enable either one for a WSL session in settings. Since you use a Claude account, the step to take is updating Desktop. People who use a third-party provider have separate guidance for connectors: the **Connectors** entry in the **+** menu is grayed out in WSL sessions before Claude Desktop v7.37095.0 and usable from that version on.